**Why `claude agents --json` can miss a running session**

If several machines or containers share one `~/.claude` directory, a Claude Code session that is actually running may not show up in the output of `claude agents --json`. The cause is that the small per-session files Claude Code keeps give no indication of whether a session elsewhere is alive. Those files include one for spotting concurrent sessions and crashes, and they are deleted as each session exits. They are stored in `~/.claude/sessions/`.